**Q: Can Zoom Video SDK cloud recordings go straight into my own S3 bucket? What do I need first?**

They can, through BYOS, which stands for Bring Your Own Storage. It is a Zoom Video SDK feature in which Zoom saves cloud recordings directly to your Amazon S3 bucket, with no downloading required. The `build-zoom-video-sdk-app` skill in the partner-built Zoom plugin (anthropics/knowledge-work-plugins) gives two prerequisites. One is a Video SDK account with the Cloud Recording add-on, which Universal Credit includes. The other is an AWS S3 bucket. Zoom's official documentation for the feature is at https://developers.zoom.us/docs/build/storage/.